Marking up a contract, completing a form while seeing visual feedback, stamping an approval, and placing a signature are all jobs that end with the same need: a copy of the PDF that carries the annotations. One plugin on the Claude marketplace handles those four jobs and then lets the user download the annotated copy. That plugin is PDF Viewer.